The Sendcloud plugin for Claude, which links a Sendcloud shipping account to Claude, includes two analytics tools and two brand tools. The analytics pair concerns transit times, one by carrier and one by shipping option. The brand pair retrieves either all brands or one brand by its ID.

```
analytics_analytics_get_carrier_transit_times
analytics_analytics_get_shipping_option_transit_times
brands_brands_get_all_brands
brands_brands_get_brand_by_id
```